`OpenTelemetry\API` and `OpenTelemetry\SDK` are the two namespace roots from which an Anthropic PHP SDK tracing setup imports its OpenTelemetry classes. Under the API root are `Globals`, directly, and `TraceContextPropagator`, in `Trace\Propagation`. Under the SDK root are `Sdk`, `TracerProvider`, `SimpleSpanProcessor` and `ConsoleSpanExporterFactory`. The Claude API client itself is separate, at `Anthropic\Client`.

```php
use OpenTelemetry\API\Globals;
use OpenTelemetry\API\Trace\Propagation\TraceContextPropagator;
use OpenTelemetry\SDK\Sdk;
use OpenTelemetry\SDK\Trace\SpanExporter\ConsoleSpanExporterFactory;
use OpenTelemetry\SDK\Trace\SpanProcessor\SimpleSpanProcessor;
use OpenTelemetry\SDK\Trace\TracerProvider;
```